**If I `terraform destroy` a skill or an Anthropic workspace, I can get it back later, right? I figured only the latest skill version goes away.**

Both are more drastic than that. With the Anthropic Terraform provider (`anthropics/anthropic`, in beta), destroying an `anthropic_skill` deletes every version of the skill, including the older ones. Destroying an `anthropic_workspace` archives the workspace for good and ends its API keys, which affects anything that authenticates with those keys.

Read the plan before running `terraform apply` or `terraform destroy`, and look for these two types among the resources to be destroyed. When you run Terraform on someone's behalf, show them the plan and wait for agreement. For the effect on other types, consult the provider's deletion protection page and the Terraform Registry.